Setting a field to `null` on a fallback entry removes that field from the retry, and giving it another value replaces it. Both are fixes for a 400 error in client-side fallback, the beta Claude Platform SDK middleware that retries refusals on listed models. The retry carries the original request's settings, which the fallback model might not accept, and `speed: "fast"` is a common cause. Change the field that the error names. In a stream, the TypeScript, C#, Java and Ruby SDKs apply only `model` and `speed` from an entry.